**Q: How should I route Claude requests once I know who's ZDR-eligible? One eligible customer resells our Claude features to their own clients, so I figured all their traffic qualifies.**

Only part of it does. For the models covered by your Platform Zero Data Retention terms, divide requests into two groups. Eligible end customers go through a workspace with zero data retention (ZDR). End customers who aren't eligible go through a different workspace that has 30-day retention.

When an eligible end customer serves Claude to customers of their own, ZDR is available for their internal use alone. Your reseller's traffic therefore gets split: internal requests can use the ZDR workspace, and the rest belongs in the workspace with 30-day retention.